The Claude Desktop notice "Claude may stop connecting to some older servers" announces a change to the commands that Claude runs in chats and tasks, such as `curl`, `git` and `ssh`. When Claude runs them there, they will stop connecting to HTTPS and SSH servers that support only older encryption methods. Finite field Diffie-Hellman key exchange and DSA keys are examples of such methods. The steps for preparing apply to Claude for Government and Claude Desktop on third-party (3P), and servers should be ready by January 4, 2027.